Claude Managed Agents (beta) leaves the use of Claude branding up to each partner. An integration can ship without referring to Claude, since that branding is optional. The naming rules take effect when the product does reference Claude. From that point, the partner picks from the allowed forms, which are "Claude Agent", "Claude" within a menu already labeled "Agents", and "{YourAgentName} Powered by Claude" for an existing agent name, and avoids the disallowed ones such as "Claude Code" or "Claude Cowork Agent".